**Could someone show me a minimal curl call for creating a service account? The sample I saw uses `$ANTHROPIC_API_KEY`, so I guess an Admin API key goes there.**

Here is the Claude API reference example for the beta endpoint `POST /v1/organizations/service_accounts`:

```bash
curl https://api.anthropic.com/v1/organizations/service_accounts \
    -H 'Content-Type: application/json' \
    -H 'anthropic-version: 2026-10-21' \
    -H "Authorization: Bearer $ANTHROPIC_API_KEY" \
    -d '{
          "name": "ci-deploy-bot"
        }'
```

Despite the variable's name, the bearer value has to be an OAuth access token with the `org:admin` scope, as Admin API keys are not accepted. Get the token from `ant auth login --scope org:admin` or a workload identity federation rule. Because the body sets only `name`, the new account receives the default `developer` role.